Lucía tests a library's catalog website. Her agent clicks a button correctly on the search page, but she worries about reusing the same handle for that button after moving to the results page or switching to a second tab.

In the Claude Messages API browser toolset, that handle is a `BrowserRefTarget`. It identifies a page element by a reference returned from a prior `read_page` or `find` result:

```json
{ "type": "ref", "ref": "ref_7" }
```

Such references have limits. They are scoped to the tab that produced them, so one obtained in the first tab does not carry over to another. They also become stale after navigation or a major re-render of the page. Once the catalog loads its results, Lucía's flow needs a new `read_page` or `find` result in that tab to get current references before it targets elements again.